**Mutating one params object from several threads**

*The client's threadsafe, great. Can my threads also share and modify a single `Anthropic::MessageCreateParams` object, or a response?*

Don't count on the SDK to protect those. In the Anthropic Ruby SDK, `Anthropic::Client` instances are threadsafe, but other classes have no locks around their underlying data structure unless otherwise specified. A simple approach is to share the client and build the params inside each thread:

```ruby
anthropic = Anthropic::Client.new

threads = ["Hello, Claude", "Say hello there!"].map do |text|
  Thread.new do
    params = Anthropic::MessageCreateParams.new(
      max_tokens: 1024,
      messages: [Anthropic::MessageParam.new(role: "user", content: text)],
      model: Anthropic::Model::CLAUDE_OPUS_5_6
    )
    anthropic.messages.create(**params)
  end
end
threads.each(&:join)
```

If threads must modify the same non-client object, add your own synchronization.